A junior engineer on call for a tutoring app notices that the AI tutor's replies seem strange, but she cannot say what is wrong or where in the code to look. She has a vague suspicion and little experience tracing such faults.

Her company monitors the tutor with Raindrop, whose MCP server (a set of tools exposed to a coding assistant) offers two routes: query the data herself, or hand the investigation to Raindrop Triage. Raindrop describes Triage as "our expert investigator for AI applications".

The second route suits her, because she does not yet know what to query. From her coding assistant she passes the problem to Raindrop Triage. Raindrop says this takes a user from "something looks off" to a code fix without leaving the editor.